A strong model can still earn its cost in an app that is obliged to run its tasks on a cheap or non-Claude model, provided its role stays small. It plans once before execution begins and then has no further exchange with the executing model during the run. For a developer using an eval to reduce the cost of a Claude-powered app, this is one of the few multi-model topologies that can pay, and it merits a preflight. The shape is the up-front plan call.